**`region_name="us-east-1"` on a federation STS client**

`region_name="us-east-1"` pins a boto3 STS client to a region. That matters for Claude API Workload Identity Federation, because AWS makes `GetWebIdentityToken`, the call that issues the identity token, available only on regional STS endpoints.

```python
import boto3

sts = boto3.client("sts", region_name="us-east-1")
```

Apply the pin if the client reports that the operation does not exist; `us-east-1` is one example region. Confirm as well that the AWS SDK version in the workload includes the API.